# How to give message bubbles different colors in light and dark mode with a Claude Code mod

A Claude Code mod is a plugin with a manifest, a `hooks.json` and a JavaScript code file. A colors mod builds its theme with `makeColors`, and that theme can carry separate message colors per mode in the Claude Desktop app's Code tab.

**1. Choose the keys.** Message colors go into `inputs.light` and `inputs.dark` of the theme that `makeColors` returns. The user's messages use `bg-user-message` for the bubble and `text-user-message` for the text. Claude's replies use `bg-assistant-message` and `text-assistant-message`.

**2. Remove competing properties.** If the mod also passes a `style` object to `$.theme.set`, delete `color` and `backgroundColor` from the matching `UserMessage` or `AssistantMessage` first. Those two properties take precedence over message colors.

**3. Add the colors.** In `register.js`, where `theme` holds the result of `makeColors`, put these lines after the `makeColors` call and before the `register` function:

```javascript
Object.assign(theme.inputs.light, { 'bg-user-message': '#d9c4a0', 'text-user-message': '#2a241d' })
Object.assign(theme.inputs.dark, { 'bg-user-message': '#4a3a2b', 'text-user-message': '#f0e7d7' })
```

**4. Load only this theme.** Put the mod's directory under `~/.claude/skills/` and move other theme mods out. Each `$.theme.set` call replaces the whole theme, and a message style vanishes when any mod in the session calls `$.theme.clear()` or sets a theme without that `style`.

**5. Look at the result.** Start a new local session and send a message. The bubble is tan in light mode and brown in dark mode.

When you substitute your own values, keep text and background well apart. Below 3:1 contrast the message falls back to the app's own colors, and `$.theme.set` reports no error, so inspect both modes by eye.